**Q: I run a contact center myself. My guess is that Lyft's only real problem before Claude was long wait times, and the conversations themselves were fine. True?**

No, the quality of the conversations was a problem too. According to Anthropic's Lyft case study, the support experience before Claude felt robotic: customers navigated rigid workflows and received copy-pasted responses that didn't address their actual situations. The strain showed on the staff side as well, where Lyft was beginning to see signs of agent burnout. Agents were trying to respond and close chats quickly, which left them no time to actually understand an issue or put a face and name to an interaction. The connection Lyft wanted to build with customers got lost.